**Invesco for Advisors (Claude plugin)**

Invesco for Advisors is a plugin listed in the Claude marketplace, at claude.com/marketplace/plugins/invesco-for-advisors. Its page carries an "Add to Claude" link, through which the plugin can be added to Claude. The listing sums the plugin up in one line: "Tools to help solve your investing and business challenges". That description names two kinds of problem, those of investing and those of the advisor's business.